**`role: "system"` as the way to restore a dropped setting**

A fresh `role: "system"` message reinstates an instruction or effort level that Claude's on-demand compaction (beta `compact-2026-09-04`, select models) dropped when it summarized the original system message. It belongs right after the next new `user` turn, which gives this order in `messages`:

1. the `compaction` block
2. the new `user` turn
3. the `role: "system"` message restating the instruction or effort level

The message then stays in the history for all later requests. When turns are kept after the block, separate placement guidance applies.